Volunteers at a food bank complain that the shift-scheduling assistant sometimes stops halfway, yet the app invites them to type a new request as though everything were finished. The code treats every pause in the same way.

With Claude Managed Agents, the session status `idle` means the agent has finished its current task and awaits input, but that covers several situations. The session may be waiting for a `user.message` to continue. It may be blocked until it receives a `user.custom_tool_result` or a `user.tool_confirmation`. It may also be paused because the session budget cap was reached. The `stop_reason` attached to the idle status tells why the agent stopped working. The developer branches on it: `requires_action` marks a session waiting on the app, and `budget_reached` marks the budget pause.